"Create and edit files", also called "Code execution and file creation", is the Claude setting that must be enabled before Skills can be used. Who controls it depends on the plan. On Enterprise plans, the admin manages it for the whole organization through the code execution switch in Organization settings. Individual Free, Pro, Max, and Ultra accounts manage it themselves in Settings. Skills run in Claude's secure sandboxed computing environment.